**Q: If Tidio automated 71% of its support, I assume it cut a big part of the support team?**

No. Tidio's support team reached a 71% automation rate across all channels with Claude-powered automation, but CTO Marcin Gwizdała said the company kept its staff. In Anthropic's customer story he put it this way: "We didn't reduce our workforce. Our support agents now have more ambitious tasks than answering for the 341st time why someone cannot log in." By his account, the change at Tidio was in the kind of work that its human support agents do, which moved away from repetitive questions such as login problems.